**`--transform 'content.#(type=="text").text' -r` in the `ant` CLI**

This pair of options prints the reply text from `ant messages create`, the command in Anthropic's `ant` CLI that sends a message to the Claude API. `--transform` takes a GJSON path, and this path picks the content block whose `type` is `text` and returns its `text` field. `-r` (`--raw-output`) prints the string unquoted. Selecting by type matters because the first block in `content` can be a thinking block.

```sh
--transform 'content.#(type=="text").text' -r
```